**Claude Managed Agents building blocks in beta on Google Cloud**

Claude Managed Agents brings a set of beta features to Claude Models on Google Cloud (Anthropic managed), the Anthropic-operated Claude API billed through Google Cloud. They include agent configurations, permission policies, vaults, GitHub access, memory stores, session budgets, outcomes, event deltas, async tools and scheduled deployments. Multiagent orchestration is on the list too, together with its dynamic workflows and session threads. Certain Messages API features also work with Claude Managed Agents, the Files API and the MCP connector among them, and each feature's Availability section gives the details.